The Claude Enterprise security center makes its results available outside the Organization settings page where it lives. Organizations that have the Compliance API can read the same results through that API. Those results come from the security center's comparison of Claude's security settings with Anthropic's configuration best practices, a feature released in beta on November 5, 2026.